**Decision guide: which Private Equity plugin skill fits an early-stage deal task**

The Claude marketplace on claude.com lists a plugin named Private Equity, which supplies deal sourcing and workflow tools for company discovery, CRM integration and founder outreach. A CRM is the system in which a firm keeps its contacts and relationships. The questions below sort three of the plugin's skills by situation.

**Is the firm going out to look for companies?**
Choose deal-sourcing. This skill carries out a private equity sourcing workflow with three parts: discovering target companies, checking the CRM to see whether a relationship already exists, and drafting personalized emails for outreach to founders. The plugin's listing recommends it for sourcing new deals and prospecting companies.

**Has a deal come to the firm?**
Choose deal-screening. It is built for fast review of inbound deal flow, which includes CIMs (confidential information memoranda), teasers and broker materials. The standard it applies is the fund's own investment criteria. Key deal metrics are extracted, a pass/fail framework is run, and the screening result fits on one page.

**Is a diligence conversation coming up?**
Choose dd-meeting-prep, where "dd" means due diligence. It covers management presentations, expert network calls, customer references and advisor sessions. For these meetings it generates targeted lists of questions, benchmarks to cite and red flags.

**Telling the first two apart.** Direction is the difference: deal-sourcing works outward from the firm and ends in draft emails, whereas deal-screening works on materials that the firm has received and ends in a one-page result.